When a ticket says "move our C# backend to Claude API version `2026-10-21`," the work is a dependency change. The backend's requests follow the API version that was current at its client library's major release, so staying on an older major version means staying on the API version that came with it. Closing the ticket requires a new major version of the Anthropic C# SDK. For `2026-10-21`, that means taking the `Anthropic` package to 13.0.0, where this API version first appeared in the SDK.